Market analyst Farah wants a research assistant that can look things up on the web and run code on the results. Her colleague in platform engineering offers to shortlist the Claude models that support both tools.

He uses the `anthropic_models` data source from the Anthropic Terraform provider. Under each model, `items.capabilities.server_tools.code_execution` covers the code execution tool and `items.capabilities.server_tools.web_search` covers the web search tool. Each holds a read-only Boolean `supported`.

```hcl
data "anthropic_models" "all" {}

output "research_candidates" {
  value = [
    for m in data.anthropic_models.all.items : m.id
    if m.capabilities.server_tools.code_execution.supported && m.capabilities.server_tools.web_search.supported
  ]
}
```

He warns Farah about one limit. Each flag is true when the model supports at least one version of that tool, not necessarily every version. A model on the shortlist is therefore not confirmed to support the particular tool version that their code names.